**The reserved names `anthropic-skills` and `claude-ai` in Claude Code**

`anthropic-skills` and `claude-ai` were reserved in Claude Code 2.1.282 (September 24, 2026). `Skill(anthropic-skills:*)` and `Skill(claude-ai:*)` allow rules covered only skills synced from claude.ai. Skill folders, command files and workflow commands in those namespaces stopped loading, while a plugin so named still loaded but yielded name ties to synced skills. MCP servers under either name listed no skills or prompts until renamed, though their tools worked. Version 2.1.283 (September 25, 2026) reverted the reservation of `claude-ai`, so items with that name loaded again and `Skill(claude-ai:*)` rules became ordinary prefix rules.